# Decision guide: where to set the Claude apps gateway URL for Claude Code

Claude Code learns the address of a Claude apps gateway, Anthropic's self-hosted SSO gateway for model traffic, from two keys: `forceLoginMethod` and `forceLoginGatewayUrl`. The right location depends on how the machine is administered.

**The machine receives administrator settings.** Use the per-OS managed settings file, delivered by MDM or placed on disk:

```json
{
  "forceLoginMethod": "gateway",
  "forceLoginGatewayUrl": "https://claude-gateway.internal.example.com",
  "parentSettingsBehavior": "merge"
}
```

**The machine has no managed settings.** Each developer adds the two login keys to `~/.claude/settings.json`, which works in Claude Code v2.1.295 or later:

```json
{
  "forceLoginMethod": "gateway",
  "forceLoginGatewayUrl": "https://claude-gateway.internal.example.com"
}
```

In both cases `/login` opens the **Cloud gateway** screen on that address, Enter connects, and the first-connect TLS fingerprint prompt appears.

The user settings route holds only while the machine stays unmanaged. When administrator settings arrive through a managed settings file, a macOS plist, a Windows HKLM policy or a policy helper, Claude Code disregards any gateway named in user settings.

Two other locations look plausible and don't do the job:

| Location | Why it fails |
|---|---|
| A project's `.claude/settings.json` or `.claude/settings.local.json` | Claude Code doesn't read the two keys from project files. |
| The gateway's `managed.policies[].cli` block | It reaches only clients that have already connected, so it can't tell a new machine where to sign in. |